A `processing_status` of `"canceling"` is what a developer sees on the batch object right after asking Claude's Message Batches API to stop a batch, for example one that was submitted twice by accident. In TypeScript, the request needs the batch's `id` and is made with `client.messages.batches.cancel`, which returns the batch carrying that status.

```typescript
import Anthropic from "@anthropic-ai/sdk";

const client = new Anthropic();

async function stopBatch(batchId: string) {
  const batch = await client.messages.batches.cancel(batchId);
  return batch.processing_status; // "canceling"
}
```